The orla-recipe-bank-eyes-check skill reads a business's own bank statement the way the bank's reviewers might, and it does so before they ask. It lists the payments that a bank may ask about. Beside each payment it gives either the document that explains it or the words 'not found'. The skill is included in Orla Finance Ai Recipes, a plugin on the Claude marketplace.